Code with Claude San Francisco (May 6, 2026) produced several recorded talks by Anthropic speakers. Dickson Tsai gave "What's new in Claude Code," Mahesh Murag gave "Memory and dreaming for self-learning agents," and Lucas Gonzalez gave "The expanding toolkit." Jess Yan and Lance Martin presented "How to get to production faster with Claude Managed Agents." The recordings also include a live coding session with Boris Cherny and Jarred Sumner.